One manifest has to state both which runtime sandbox pods use and which Kubernetes nodes they go to, for self-hosted Claude Managed Agents on nodes without gVisor or Kata. It names `runc`, the standard container runtime, selects the labeled sandbox nodes and tolerates their taint:

```yaml
apiVersion: node.k8s.io/v1
kind: RuntimeClass
metadata:
  name: runc
handler: runc
scheduling:
  nodeSelector:
    cma.anthropic.com/sandbox-node: "true"
  tolerations:
    - key: cma.anthropic.com/sandbox-node
      operator: Equal
      value: "true"
      effect: NoSchedule
```

Dropping `scheduling` would allow sandboxes to start alongside other workloads, so it stays. The file is called `runc.yaml`, and `kubectl apply -f runc.yaml` adds it to the cluster.